**I thought Claude's SDK thread helper recovered from failures automatically. Why didn't it retry when my stream dropped?**

Its automatic recovery covers a specific list. The helper for message threads (a beta Messages API feature that stores the conversation server-side for a short time) replays the full conversation once on `thread_not_found`, `thread_already_continued` or `thread_continue_in_flight`. A dropped stream is not on that list, and the helper does not retry it.

Your code re-sends the interrupted turn by calling the helper's send method with no messages. In TypeScript (`@anthropic-ai/sdk` 1.2.0 or later), where `thread` came from `client.beta.messages.thread(...)`:

```typescript
await thread.send();
```

The other SDK helpers follow the same rule. In Ruby the method is `send_message`, and in C# and Go it is `Send`.